**Checking what a plugin sent to a mocked MCP server**

A Claude Code plugin eval has two ways to examine the MCP calls a plugin made. The first stops the run at a bad input, scores it 0 and records why; you set it up with an `expect:` block in the mock file's frontmatter. The second treats the calls as material for a pass/fail grader, which you point at `target: mock_calls`. Both work with `claude plugin eval` in Claude Code v2.1.269 or later. A guarded mock looks like this:

```markdown
---
expect:
  title: string
---

Created issue #4821: {{input.title}}
```